An extra round of questions from Anthropic's support team can be avoided when one person writes in about a problem that a colleague is having with Claude. The reporter should say when the problem began, include whatever screenshots or error messages exist, and give the colleague's work email address. The place for these details is the opening message of the support conversation.